**Writing an MCP server. Which fields must my prompt result have?**

For a `prompts/get` request in Model Context Protocol (MCP) version 2026-07-28, the result type is `GetPromptResult`, and two of its fields are mandatory. The first is `resultType`, a string. The second is `messages`, an array of `PromptMessage` objects.

You may add `description`, an optional string describing the prompt, and `_meta`, an optional `ResultMetaObject`. The type is also open: its index signature allows additional keys beyond the named ones, with values of type `unknown`.

```ts
interface GetPromptResult {
  _meta?: ResultMetaObject;
  resultType: string;
  description?: string;
  messages: PromptMessage[];
  [key: string]: unknown;
}
```